**Updating skills and plugins across many devices**

Pushing files to each computer for every skill or plugin update can be avoided in Claude Desktop on a third-party provider (3P), where configuration is the distribution channel. The recommended approach lets an admin ship an update by editing a single configuration value. To use it, host a plugin marketplace, either in git or over HTTPS, and reference it with `allowedPluginMarketplaces`, which admins can also set from the Enterprise Admin Console.